**Pre-launch checklist for a product built on the Claude Agent SDK**

Before an agent built with the Claude Agent SDK in Python or TypeScript goes to customers, check four things.

1. **Authentication.** Confirm that the product uses API key authentication. Third-party developers may not offer claude.ai login or claude.ai rate limits for their products unless Anthropic has previously approved it, and agents built on the Agent SDK fall under that rule.

2. **References to Claude.** Mentioning Claude is optional for partners who integrate the SDK. If the product does mention it, use one of three forms:
   - "Claude Agent", the preferred wording for dropdown menus
   - "Claude", inside a menu that is already labeled "Agents"
   - "{YourAgentName} Powered by Claude", when the agent has an existing name

3. **Resemblance to Claude Code.** Remove "Claude Code" and "Claude Code Agent" wherever the product uses them as its reference to Claude. Remove Claude Code-branded ASCII art and any visual element that mimics Claude Code. The product should keep its own branding and should not appear to be Claude Code or any other Anthropic product. Doubtful cases go to the Anthropic sales team, which handles questions about branding compliance.

4. **Terms.** Anthropic's Commercial Terms of Service govern use of the Agent SDK, and they continue to apply when the SDK powers products and services offered to your own customers and end users. The exception is a specific component or dependency covered by a different license, which that component's LICENSE file indicates.